**Threat model: which secrets and commands go where in Claude Managed Agents**

Four exposures deserve a look when an agent uses both MCP (Model Context Protocol) servers and custom tools, which your application executes.

| Exposure | What prevents it |
|---|---|
| MCP tokens travel with a reusable agent definition. | The `mcp_servers` array has no auth field. Entries hold `type`, `name` and `url` only, and the OAuth credentials live in a vault, a credential store that Anthropic manages. |
| A credential has to reach the right server. | Each vault credential is tied to one MCP server URL, and Anthropic pairs credentials with declared servers by that URL. |
| The agent approves its own custom tool call. | You do, by keeping API credentials out of the agent's reach. |
| Sandbox commands run on your computer. | You do, by withholding the agent toolset from the runner on a cloud environment. |

The first two protections come from the platform's design. The vault joins at session creation:

```json
{
  "agent": "agent_abc123",
  "environment_id": "env_abc123",
  "vault_ids": ["vlt_abc123"]
}
```

The last two concern the session tool runner, the Python, TypeScript and Go SDK component that runs custom tool calls for you. It acts on the first confirmation of a call without regard to the sender, so an agent holding your API credentials could confirm a call that was meant for a person.

The runner should receive every custom tool that this client answers. On a cloud environment it must never receive the agent toolset (`agent_toolset_20260401`, which includes `bash`), because the commands executed in the sandbox would also execute on your machine.